**A bracketed sentence where the header value should be**

Yuki, a network engineer at a shipping company, downloads the Claude Desktop configuration through the Admin API to point it at a new address. Where she had saved a header value, she finds `[stored on server - enter a new value to replace]`.

This is expected. Saved header values are never returned: in every `headers` or `customHeaders` map, each stored value reads as that placeholder. Sending the placeholder back in a POST to `https://api.anthropic.com/v1/organizations/desktop_config` keeps the stored value.

The actual value is required in two cases, or the write fails with `400`:

- Nothing is stored under that header name yet, as with a first write or a renamed header or server.
- The same write changes where those headers are sent, for example with a new `baseUrl`.

Yuki's edit sets a new `baseUrl`, so she replaces the placeholder with the real value before sending.